**I'm reusing request code from our Claude API service, and it sets `fallbacks`. I figured Bedrock would honor it too. Does it?**

It doesn't. The `fallbacks` parameter is how you request server-side fallback, and Amazon Bedrock's `bedrock-runtime` endpoint, home of the `InvokeModel` and `Converse` APIs, has no support for that feature. Take `fallbacks` out of the requests you send to Claude on this endpoint. The replacement is the client-side fallback pattern, in which the fallback is handled on your side of the connection instead of by the server.